**Same task, different role rules for a teammate and a bot**

A teammate and a service account can both call `POST /v1/user_profiles` to register an end customer on Claude Platform, yet they qualify in different ways. For the teammate, the role has to be held in the organization, and four roles are accepted: developer, admin, owner, and primary owner. For the service account, two roles are accepted, developer and admin, and either may be held in the organization or in the workspace. Check who the credential belongs to before deciding whether its role allows creating or managing user profiles.